Pressing `y`, `n` or `u` stopped working as an answer to three kinds of plugin question in Claude Code 2.1.326, which came out on November 16, 2026. To respond, a user picked an entry from a list with the arrow keys and pressed Enter, and Esc cancelled. The questions converted this way were the uninstall, remove and switch questions of `/plugin`.